**Three ways a background-tool loop finishes**

A school district's planner has Claude recompute bus routes, which takes many minutes. Its `while True` loop either never returns or returns too soon, and the developer wants a clear list of exits.

Anthropic's Python tutorial for async tools on the Claude Messages API, where slow calls keep running between requests, defines `run_loop` with three normal endings:

1. `stop_reason` is neither `tool_use` nor `end_turn`, for example `max_tokens`. That response stays out of `messages`.
2. Claude ends its turn and no call is running.
3. Claude ends its turn while a call is running, and none finishes within 30 minutes (`MAX_IDLE_SECONDS = 1800`).

The first exit is checked before anything is stored:

```python
if response.stop_reason not in ("tool_use", "end_turn"):
    print(f"Claude stopped early: {response.stop_reason}")
    return
```

A failed request or an error during a wait also stops the loop, so a `finally` block ends any calls still running.